**Opting a Go request into the MCP connector beta**

Because the Claude API's connection to remote MCP servers is still in beta, a Go request has to declare that beta. The SDK supplies a typed constant for it. The name says "MCPClient" rather than "connector" and ends in a date written with underscores: `anthropic.AnthropicBetaMCPClient2025_11_20`. It belongs inside the `[]anthropic.AnthropicBeta` slice assigned to `Betas`.

```go
params := anthropic.BetaMessageNewParams{
    Model:     "claude-opus-5-6",
    MaxTokens: 16000,
    Betas:     []anthropic.AnthropicBeta{anthropic.AnthropicBetaMCPClient2025_11_20},
    // MCPServers, Tools and Messages go here too
}
```